Before upgrading the Zoom Apps SDK, a developer needs to know whether a new version brings breaking changes, and the Zoom plugin's zoom-apps-sdk migration guide points to the changelog for that. It is found at https://github.com/zoom/appssdk/releases, the releases page of zoom/appssdk on GitHub. The SDK itself is distributed through NPM, where it is published under the name `@zoom/appssdk`.